An administrator who wants every developer's copy of Claude Code to have both the official plugins and the company's in-house plugins follows a common pattern. The managed settings, meaning the policy that every machine in the organization reads, permit two plugin catalogs: the official marketplace at `anthropics/claude-plugins-official` on GitHub and the organization's own marketplace. Most organizations take this route. To make both catalogs present on every machine, the policy registers each one with an entry under `extraKnownMarketplaces`.